**An app with only a redirect URI on `auth.example.com`**

Consider a Linked billing app (Claude Platform OAuth beta) that has no homepage, no proven domain, and a redirect URI on `auth.example.com`. Its owner can still publish it, provided client authentication is set up and Anthropic invoices the organization for API usage, with no prepaid credits purchased. Domain proof and a homepage aren't needed in that case, and the rule for redirect URIs doesn't apply. The payment arrangement that allows this is named invoiced billing.